A developer at a travel startup, Yuki, puts the current time at the very top of a long prompt, followed by pages of destination notes. She marked the end of the notes so Claude could reuse its work, yet no later request ever seems to benefit.

The timestamp is the cause. In Claude prompt caching, a cache breakpoint (a block carrying `"cache_control": {"type": "ephemeral"}`) caches the work for everything up to that point. A follow-up request uses the cache only if its content up to and including the breakpoint is identical. Because the time changes on every call, the content before her breakpoint never matches. Yuki can fix this by keeping the unchanging notes first, with the breakpoint on their block, and moving the time into a later block after the breakpoint.